**Handling refusals without writing retry logic**

Developers who would rather not decide which model should take over after a refusal, or write code to resend the request, can leave both jobs to the Claude API. According to Anthropic, the API can pick the fallback model and perform the retry on its own, except in refusal categories for which Anthropic recommends no fallback, where the refusal remains. The beta feature that does this, dated July 24, 2026, is the `"default"` mode of the `fallbacks` parameter.